# Pairing session: three inputs, one Claude request in Ruby

Mira and Tomás were building a Ruby tool that compares a floor plan image with a lease PDF using `claude-opus-5-6`. They used the Claude Files API through `client.files`, which works without a beta header in Anthropic Ruby SDK 1.64.0 or later.

Tomás began by typing `client.files.upload(file: "lease.pdf")`. Mira stopped him: a plain `String` is uploaded as the contents of the file, so the call would have sent the text `lease.pdf` and left the real document unopened. Both files lived on disk, so each needed a `Pathname` inside `Anthropic::FilePart`:

```ruby
require "pathname"

lease = client.files.upload(
  file: Anthropic::FilePart.new(Pathname("lease.pdf"), content_type: "application/pdf")
)
plan = client.files.upload(
  file: Anthropic::FilePart.new(Pathname("plan.png"), content_type: "image/png")
)
```

"How does the request tell them apart?" Tomás asked. Mira pointed to the block type. The PDF goes in a `"document"` block and the picture in an `"image"` block, while both use a source of type `"file"` with a `file_id`:

```ruby
message = client.messages.create(
  model: :"claude-opus-5-6",
  max_tokens: 16000,
  messages: [{
    role: "user",
    content: [
      { type: "document", source: { type: "file", file_id: lease.id } },
      { type: "image", source: { type: "file", file_id: plan.id } },
      { type: "text", text: "Does the floor plan match the lease description?" }
    ]
  }]
)
```

A third input came up later: the agent's notes, held in a variable named `content` and never saved. Mira explained that in-memory data needs no `Pathname`. It is wrapped with a filename and content type, then passed as `file:`:

```ruby
notes = client.files.upload(
  file: Anthropic::FilePart.new(content, filename: "notes.txt", content_type: "text/plain")
)
```